# Worked example: one practice essay with bar-prep-questions

Suppose a student sitting for a traditional UBE bar exam runs essay mode of `/law-student:bar-prep-questions`, a skill in the law-student plugin from Anthropic's claude-for-legal repository. Evidence is one of this student's weak areas.

**The prompt.** The skill directs Claude to match the format to the exam and jurisdiction, so this student receives an MEE-format prompt, the essay format assigned to traditional UBE states. A student in a NextGen Bar Exam jurisdiction would instead get the integrated performance task / short-answer format, following the NCBE's current released samples. A state-specific exam, such as California's or Louisiana's, calls for that state's own essay format.

**The subject.** Evidence can be drawn from the student's weak areas, or the student can name a subject. In both cases it must be one that the student's exam tests.

**The grading.** Once the essay is written, Claude is to examine four things: which issues were spotted and missed, whether rule statements are accurate and complete, whether the rule was applied to the facts instead of both being restated, and whether the answer is readable and follows IRAC/CRAC or an equivalent structure.

**The report.** Feedback uses this template:

```markdown
## Essay feedback

**Issues spotted:** [X] of [Y]
**Missed:** [list — these are points left on the table]

**Rule statements:** [Accurate / close / wrong — for each issue]

**Analysis:** [Did they actually apply, or just list rule + facts?]

**Organization:** [Clear or muddled]

**If this were graded:** [Pass / borderline / not yet — with what to fix]
```

An essay that catches three of four issues shows 3 of 4, with the fourth listed as missed. Each issue's rule gets its own rating, and the verdict arrives with what to fix.